**Why Zoom rejects a Meeting SDK Web signature**

HS256 is the algorithm that a Zoom Meeting SDK for Web signature must use, and signing with any other one is a common reason for rejection. Three more reasons appear beside it in the Zoom plugin's error-code reference in Anthropic's knowledge-work-plugins repository: an `appKey` field that is absent or wrong, a time difference (clock skew) between your server and Zoom, and an SDK Secret that does not correspond to the SDK Key. Each can produce the message "Signature is invalid", which is error 3712.